Agents in a Claude Managed Agents workflow run (beta) share files but not threads. All of a run's agents work with the same files, and the place that holds them is the session's sandbox. Every agent's prompt comes from the workflow, the program that the session's agent wrote. The separate place where each agent acts on its prompt is created by the server when the workflow needs it, and it is called a session thread.